**What `latest` points to for a Claude API Skill**

When a Skill in the Claude API is referenced as `latest`, the reference resolves to the newest Skill Version of that Skill. No Skill exists without a version, so there is always one to resolve to. The Skill object, which the Create Skill endpoint (`POST /v1/skills`) returns, records the ID of that newest version in a field that is never left unset: `latest_version_id`.